**File creation in Claude**

File creation is how Claude responds when the file format itself is what a person needs. Typical cases are a spreadsheet for Excel, a PDF to send on, or a deck to open in PowerPoint. Claude creates the file, and the user can then download it, open it in Google Drive, or open it in the app that owns that format.